**Self-test: match the need to the Claude Platform feature**

Each question concerns an agent on a model with preserved thinking, such as Claude Mythos 5.2, where a `thinking` block stays valid only while the system prompt, tool set and earlier messages are sent back unchanged.

**1. A teammate mentions `defer_loading`. Which feature is that part of?**
The tool search tool. It covers `defer_loading` together with searching for tools.

**2. Instructions and available tools have to shift halfway through a session. Which feature do you study?**
Mid-conversation system messages and tool changes. It includes messages with `role: "system"`, `clear_at`, and the pair `tool_addition` and `tool_removal`. It also allows a tool to be defined inside a message, and that part is in beta as `inline-tools-2026-09-15`.

**3. The transcript is getting too long. Whose shortening does the check accept?**
The shapes it honours come from the platform's server-side compaction and context management. On-demand compaction is one of them, under the beta `compact-2026-09-04`. The check compares the conversation as you sent it, so the API's own threshold compaction and context editing never count as edits, whereas truncation in your client does.

**4. Which two identifiers belong to the prefix check itself?**
`prefix_mismatch_behavior` and `input_transformations`. The prefix check recomputes the record of the conversation from your request and requires it to match the block's `signature`.

**5. You tested one model. Can you assume the same outcome on another?**
No. The result of the check is documented model by model, and defaults differ by model and by surface, so look up each model that you call.